The `control-area` argument of the sox-testing skill in Anthropic's Finance & Accounting plugin says which controls to test. It accepts `revenue-recognition` (order-to-cash), `procure-to-pay` or `p2p` (procurement and AP), `payroll`, `financial-close` (period-end close and reporting), `treasury` (cash management), `fixed-assets`, `inventory`, `itgc` (IT general controls covering access, change management and operations), `entity-level` (entity-level and monitoring controls) and `journal-entries`. Any specific control ID or name is also valid.

```
/sox financial-close 2024-Q4
```